**Self-serve HIPAA configuration for Claude**

Self-serve HIPAA configuration is a change that Anthropic announced in a Claude changelog entry titled "HIPAA configuration is now self-serve." It means that an eligible admin can get a Claude organization ready for HIPAA on their own. The entry lists Enterprise and API as the account types that it applies to, and it limits the ability to admins who are eligible.